An engineering manager's incident report is accurate but heavy: section 4 rambles in the passive voice, and the executives who will read the summary won't follow the jargon. Pasting paragraphs into a separate chat window and back again wrecks the formatting.

Claude for Word does this general document editing inside Microsoft Word. The add-in, available on Pro, Max, Team, and Enterprise plans, can be asked to tighten or restructure prose, and it edits selected text while preserving surrounding styles, numbering, and formatting. For the wordy part, the manager writes: "Tighten section 4 and drop the passive voice." For the summary, the manager selects the passage and writes: "Rewrite this for a non-technical audience."

Using tracked changes mode makes each edit a revision in Word's review pane, which the manager reviews before accepting.